A university lab keeps two GitHub organizations, one for active research code and one for a teaching program that has ended. Professor Adeyemi, an Owner of the lab's Claude organization, wants Claude's reviews stopped across the teaching organization without opening each repository in turn. Claude's Code Review handles this from one row. In **Organization settings > Claude Ship** on claude.ai, she clicks **Edit** on that GitHub organization's row in the **Repositories** table and selects **Off**. The change also turns off repositories in that organization that were added one at a time, so she should first check whether any of them still need reviews. The switch under **Review** is the wrong control here, because it turns off Code Review for everything.